Nadia handles build automation for a small analytics company. Her developers want a routine for checking their own work by hand, and she wants the same review to run in the pipeline.

Anthropic's Code Review Plugin describes both. In the standard workflow, a developer creates the PR, runs the review locally for terminal output, reads the feedback and makes any necessary fixes. Posting the review on the PR is optional, and the merge follows when ready.

```bash
# Run local review (outputs to terminal)
/code-review

# Optionally post as PR comment
/code-review --comment
```

As part of CI/CD (the automated build and delivery pipeline), the review is triggered on PR creation or update, and the `--comment` flag is used so that review comments get posted. The run is skipped if a review already exists.

```bash
/code-review --comment
```